**During a KMS outage, could I spin up a fresh organization webhook endpoint, or edit one that never touched our key?**

Probably not. When Anthropic can't use the customer-managed encryption key on your default workspace, the failures reach beyond the endpoints that depend on it, meaning those with at least one value encrypted by the key. In this Claude API beta:

- Create, update, and replace-secret requests usually fail for all endpoints.
- List requests fail entirely if even one endpoint depends on the key.

These requests usually return a `500`. The narrower failures are deliveries, get requests, and delete requests, which break only for the dependent endpoints. Restoring Anthropic's use of the key is what ends the outage.